A data engineer named Farid had a nightly job that reached the company's internal tools through MCP servers. This morning it fails with HTTP 403, though nobody has touched the code.

The response body from the beta Claude Messages API shows `organization_mcp_servers_disabled` in `error.details.error_code`. That code means an admin of the organization has turned off MCP servers in the Console, so a request cannot use the `mcp_servers` parameter.

The cause is an organization setting rather than a mistake in Farid's request, and his next step is to talk to an admin about it. He should not confuse it with `mcp_server_name_invalid`, an HTTP 400 error that is about a server name the model does not accept and that renaming the server resolves.